**Q: I have a list of prompts that I currently loop through with `client.messages.create` in Python. How do I send them to Claude as one background job instead?**

Use the Claude Batch API, which processes requests asynchronously within 24 hours at 50% off every token. In the Anthropic Python SDK, call `client.messages.batches.create` with a `requests` list. Each entry has two keys: `custom_id`, which identifies the request, and `params`, which holds the same parameters as a normal `client.messages.create` call. In this example, `MODEL` is your model ID string, and each item in `claims` has an `id` and a `summary`.

```python
import anthropic

client = anthropic.Anthropic()

batch = client.messages.batches.create(
    requests=[
        {
            "custom_id": c["id"],
            "params": {
                "model": MODEL,
                "max_tokens": 1024,
                "system": "You triage insurance claims.",
                "messages": [
                    {"role": "user", "content": f"Claim {c['id']}: {c['summary']}"}
                ],
            },
        }
        for c in claims
    ]
)
```

Batch requests are single-shot, so no tool loop runs inside the batch.